# Code review: parsing `spend_summary` in Python

This Python function processes one item from the Claude API's beta organization endpoint `GET /v1/organizations/spend_limit_increase_requests`.

```python
def describe(req):
    summary = req["spend_summary"]
    left = summary["amount"] - summary["period_to_date_spend"]
    fallback = summary["auto_raise"]["reverts_to"]
    return req["actor"]["email"], left, fallback, summary["scope"]
```

**Comment 1: the subtraction fails.** In the endpoint's example response, `amount` is `"50000"` and `period_to_date_spend` is `"12050.5"`. Both are strings, so they need conversion before arithmetic. The summary also holds `actor`, `auto_raise`, `currency` (such as `"USD"`), `period`, `scope`, `source` and `spend_limit_id`.

**Comment 2: the key name is wrong.** The `actor` object uses `email_address`. Its other fields in the example are `user_id`, `name`, a boolean `deleted`, and `type` set to `"user_actor"`. The `resolved_by` object has the same shape.

**Comment 3: `reverts_to` is an object.** Inside `auto_raise`, it sits beside `expires_at` and `spend_limit_increase_request_id` and looks like `{"amount": "50000", "type": "amount"}`. Similarly, `scope` and `source` are objects such as `{"type": "user", "user_id": "user_..."}`.

**Comment 4: check the status.** The endpoint includes a live `spend_summary` for the requester on pending requests, so a report that depends on live figures should use those.

```python
from decimal import Decimal

def describe(req):
    if req["status"] != "pending":
        return None
    summary = req["spend_summary"]
    left = Decimal(summary["amount"]) - Decimal(summary["period_to_date_spend"])
    fallback = summary["auto_raise"]["reverts_to"]["amount"]
    return (req["actor"]["email_address"], left, fallback,
            summary["scope"]["user_id"])
```

The revision follows the shapes in the example response, where `scope` has the type `"user"` and `reverts_to` has the type `"amount"`.